**A dismissed startup question**

Aisha, a data analyst, started `claude` in a hurry and pressed Esc on a dialog about her browser. A week later she wants Claude Code to pull figures from a web dashboard and wonders why the offer never returned.

The dialog was "Claude in Chrome extension detected", and the answer to it changes Claude Code's **Enabled by default** setting, which connects Chrome without the `--chrome` flag:

- **Yes, use my browser** turns the setting on and connects the current session.
- **No, keep browser tools off**, or Esc, turns the setting off, and Claude Code stops offering to set up Chrome.

Esc therefore counted as a no. To change her answer for later sessions, Aisha runs `/chrome` in Claude Code and selects the option that turns Chrome on by default.